**When repeated code should become a bundled script**

If a task forces the same code to be written again on every request, that code is worth saving as a script inside the Claude skill. PDF rotation is such a task: each request along the lines of "Help me rotate this PDF" calls for identical code, so a stored `scripts/rotate_pdf.py` file is helpful. This reasoning appears in the planning step of the skill-creator skill in Anthropic's financial-services repository, where the illustration is a skill named `pdf-editor`.